An account executive selling software to cautious legal departments notices that buyers ask about the reputation of the underlying AI as much as its features. Ross McNairn, CEO of the legal technology company Wordsmith, spoke to this in Anthropic's customer case study. He said Claude has great positioning in terms of "how trusted it is by lawyers because of how seriously they take the ethical components." Beyond technical performance, the case study says, Claude's trustworthy brand proved critical for risk-conscious legal departments, making it "a much easier sell" according to McNairn. The case study gives two reasons Claude was easier to sell to risk-averse legal departments: the lack of controversy and a strong ethical stance. The quoted judgments are McNairn's own.